**Q: Skill usage for one specific day. Which parameter?**

Use `date` on the Claude API's beta Get Skill Usage endpoint, `GET /v1/organizations/analytics/skills`. The value is a UTC date written as YYYY-MM-DD, and it picks the single day whose skill usage you want:

```
GET /v1/organizations/analytics/skills?date=2026-02-10
```

The earliest date allowed is 2026-01-01. The day follows UTC rather than your local time zone. Send either `date` or `starting_date`, the parameter that opens a multi-day range, but not both in the same request. The endpoint serves organizations on a Claude Enterprise plan and needs an API key carrying the `read:analytics` scope.